**Creating an environment with AWS credentials**

A developer on Claude Platform on AWS uses AWS credentials, not an Anthropic API key, to create an environment. The request is signed with AWS SigV4, which curl handles through two options:

```bash
--aws-sigv4 "aws:amz:$AWS_REGION:aws-external-anthropic" \
--user "$AWS_ACCESS_KEY_ID:$AWS_SECRET_ACCESS_KEY"
```

The same `$AWS_REGION` value appears in the signing string and in the hostname. The signed POST for this beta Create Environment call is sent to `https://aws-external-anthropic.$AWS_REGION.api.aws/v1/environments`.